After a hectic launch day, startup founder Anika has lost track of what she asked Claude Code to check on repeatedly or remind her about. She kept a scratch list, but it no longer matches what keeps popping up.

Claude Code can tell her directly. Session-scoped scheduled tasks, the prompts set to run later or on repeat inside a session, can be listed or cancelled by asking in natural language:

```text
what scheduled tasks do I have?
```

Once she spots one that is no longer useful, she removes it the same way:

```text
cancel the deploy check job
```

She can also reference the underlying tools directly: `CronList` shows the tasks, `CronDelete` cancels one by its ID, and `CronCreate` schedules a new one.